**LiteLLM virtual keys as gateway tokens for Claude for M365**

A LiteLLM virtual key is the credential to hand users as the gateway token for the Claude Office add-ins when LiteLLM, a third-party proxy, is the LLM gateway. Create one for each user or team; the proxy needs a connected database to support them. Two cautions apply. Keep the key out of extension attributes, and never assign it to a proxy admin user, since a key that a proxy admin owns can call LiteLLM's admin endpoints.